**A custom classifier that never starts**

Defining a custom classifier is not enough to make Claude Approvals run it. Some rule that matches the pull request has to mention it by its `repo/` name, for example `repo/change_risk`, whether under `advisory`, in a `reuse` condition, in an override's `if`, or in the rule's own `if`. Fork pull requests add a second requirement: until a maintainer has vouched for the commit, no `repo/` classifier begins. Organizations on Team and Enterprise plans can use Claude Approvals as a public beta.